**I'm an hour into a Claude Code session in my terminal and have to leave. Must I restart it to get remote access, and would I lose the conversation?**

There's no need to restart. In the CLI session you already have open, run `/remote-control` or its short form `/rc`. This starts a Remote Control session that carries over your current conversation history, so you can continue from claude.ai/code or the Claude mobile app. Add an argument if you want a custom title:

```text
/remote-control My Project
```

If you haven't yet accepted the one-time confirmation, a dialog appears first; select **Enable Remote Control** to connect. The `--verbose` flag is not available with this command. Leave the computer on and the `claude` process running while you're away.